**Q: Somebody changed one of our federation rules and nobody remembers doing it. Can Terraform show who last touched it and when?**

It can. Each entry in `items` from the Anthropic Terraform provider's `anthropic_federation_rules` data source carries audit fields. `updated_at` records when the rule was last updated, and `updated_by_actor_id` holds the tagged ID of the actor that last updated it.

Creation and archiving follow the same pattern, with `created_at` and `created_by_actor_id`, and `archived_at` and `archived_by_actor_id`. The actor fields hold a tagged ID of the `user_` or `svac_` form, and all six fields are read-only Strings.

```hcl
data "anthropic_federation_rules" "all" {}

output "last_updated_by" {
  value = { for r in data.anthropic_federation_rules.all.items : r.id => r.updated_by_actor_id }
}
```